**SRA tools as a fallback in the nextflow-development skill**

SRA tools (the `sra-tools` package from the bioconda channel) are the fallback download route in the GEO/SRA data acquisition reference of the nextflow-development skill, part of the bio-research plugin in anthropics/knowledge-work-plugins. The skill normally downloads FASTQ sequencing files from ENA, which the reference describes as faster than SRA. If those ENA downloads fail, the data may need to be fetched directly from SRA, and the tools for doing so are installed in their own conda environment:

```bash
conda create -n sra_tools -c bioconda sra-tools
```